**Example of a hand-built `HttpRequest` in the new Claude Java SDK?**

I need a request object to feed into a test of my interceptor. SDK release for API version `2026-10-21`. What should the builder chain look like?

**Answer:** Set the base URL on the builder before you call `build()`:

```java
HttpRequest request = HttpRequest.builder()
    .method(HttpMethod.GET)
    .baseUrl("https://api.anthropic.com")
    .build();
```

The `.baseUrl(...)` line is the part that older snippets tend to lack. Version 2 of the Java SDK let you skip it and handed back a request with a `null` base URL. In the release for `2026-10-21`, leaving it out makes `build()` throw an `IllegalStateException`.